The endpoint `DELETE /v1/skills/{skill_id}` in the Claude API's Skills API is the call to review most carefully when leaving the `skills-2025-10-02` beta. It deletes an Agent Skill, a folder of instructions, scripts, and resources that extends Claude. With the header `anthropic-beta: skills-2025-10-02`, the request returns a 400 error as long as any version of the Skill exists. Without the header, the request succeeds and takes all of the Skill's versions with it.

```http
DELETE /v1/skills/skill_01AbCdEfGhIjKlMnOpQrStUv
```

Any integration that used the beta's 400 error as a safeguard needs a check of its own before sending this request.